**When a ticket lands in the wrong queue, my leads ask me why, and I have no answer. Would moving to Claude change that?**

It can. Claude is able to give a short explanation of each classification, so a support ticket's label can come with a brief reason for the choice. Many traditional machine learning (ML) models offer little insight into their decision-making, which may be why you have nothing to show your leads today.

The explanations help in two ways. They help your team trust the automation, and they help you adjust it when needed. Needing explanations for classification decisions is one of the key indicators for choosing Claude over a traditional ML approach to ticket routing.